Two pipelines at a news archive tag old articles with schema-shaped JSON from Claude. One submits batches and saves every result marked `succeeded`. The other goes through OpenAI SDK compatibility and assumes `finish_reason` of `length` always means the token limit was hit. Each misreads a rare structured outputs failure.

On models later than Claude 5.5, output that doesn't match the schema can end with the stop reason `schema_enforcement_failed`. In batch results, such a response has the result type `succeeded`, so that label alone doesn't show the JSON is usable. The batch pipeline should parse only responses whose `stop_reason` is `end_turn`.

With OpenAI SDK compatibility, the same failure appears as `finish_reason` `length`, identical to the value at the token limit. The second pipeline can't tell the two cases apart from that field, and in either case the output might not match the schema.